"Request full Microsoft 365 files," the Claude changelog entry about Claude asking for a full file instead of only its extracted text in Claude apps that can save files, also stated who was getting the capability. Anthropic described it as rolling out on Pro, Max, and Ultra plans. For Team and Enterprise plans, the rollout was to eligible organizations. In each case it was delivered through the Microsoft 365 connector.